# Lab exercise: a tide lookup tool whose arguments print live

**Goal.** Build a Zod-typed tool for the Claude API's TypeScript tool runner (beta) and watch its input arrive on the terminal.

**Step 1: define the tool.** Import `betaZodTool` from `@anthropic-ai/sdk/helpers/beta/zod` and `z` from `zod`. Describe the input as a Zod object. The async `run` function receives input that has already been validated, and its return value becomes the tool result.

```typescript
import Anthropic from "@anthropic-ai/sdk";
import { betaZodTool } from "@anthropic-ai/sdk/helpers/beta/zod";
import { z } from "zod";

const client = new Anthropic();

const getTides = betaZodTool({
  name: "get_tides",
  description: "Get tide times for a harbor",
  inputSchema: z.object({ harbor: z.string().describe("Harbor name") }),
  run: async ({ harbor }) => `High tide in ${harbor} at 14:10`,
  eager_input_streaming: true,
});

const runner = client.beta.messages.toolRunner({
  model: "claude-opus-5-6",
  max_tokens: 64000,
  tools: [getTides],
  messages: [{ role: "user", content: "When is high tide in Brest?" }],
  stream: true,
});
```

Passing `eager_input_streaming` as an option needs `@anthropic-ai/sdk` 0.136.0 or later. On an older release write `{ ...betaZodTool({...}), eager_input_streaming: true }`.

**Step 2: print both delta types** for each `messageStream` that the runner yields.

```typescript
for await (const event of messageStream) {
  if (event.type !== "content_block_delta") continue;
  switch (event.delta.type) {
    case "text_delta":
      process.stdout.write(event.delta.text);
      break;
    case "input_json_delta":
      process.stdout.write(event.delta.partial_json);
      break;
  }
}
```

**Step 3: compare.** Remove the eager flag and run again. The API now buffers each tool-input parameter, so `input_json_delta` lands in a single burst at the end.

**Step 4: plan for failure.** Restore the flag. The SDK parses eager input once the tool's content block closes. Input that breaks the Zod schema is kept away from `run()`, and JSON that is beyond parsing rejects the iteration, so wrap both loops in `try`/`catch`. Before real use, also check each turn's `stop_reason`, because truncated input can pass validation.